Consider a benchmark run that sends two million input tokens and receives one million output tokens, with caching set aside. At $2 USD per million for input and $10 USD per million for output, it comes to $4 plus $10, or $14 USD. Those two rates are the ones Anthropic applies to Claude Sonnet 5 in its cost-and-intelligence guide for Claude Platform.